Claude Code is described by Anthropic as a coding agent and also as "a general-purpose agent that happens to work through code." Anthropic's January 22, 2026 article on Agent Skills illustrates this with a financial report. Claude Code can call APIs for research, store data in the filesystem, analyze that data with Python, and synthesize insights. Every step happens through code, so the scaffolding around the agent becomes as simple as bash and a filesystem.